To update a camera overlay from a Zoom App's sidebar, for instance to show a name tag, the two instances of the app need to exchange a message. In Zoom Apps SDK camera mode this works without calling `connect()`, according to the Zoom plugin in Anthropic's knowledge-work-plugins repository. The receiving side registers a listener for the `onMessage` event:

```javascript
zoomSdk.addEventListener('onMessage', (event) => {
  if (event.command === 'show-nametag') {
    document.getElementById('name').textContent = event.name;
  }
});
```

The sidebar then sends its command object with `postMessage`:

```javascript
zoomSdk.postMessage({ command: 'show-nametag', name: 'John' });
```